**How to scope a key for a month-end spend review in Claude Enterprise**

At month end, a finance script pulls cost figures, labels projects by cost code, and settles members' requests for higher limits. One Enterprise Admin API key can hold scopes from several APIs, so the whole routine can run on a single key.

1. **Pull the reports.** Select `read:analytics`. It covers token usage and cost reports from the Usage and Cost Analytics API, and it covers engagement, adoption, cost, and usage reports from the Claude Enterprise Analytics API. No second analytics scope is required.

2. **See how projects are labeled.** Select `read:project_tags` to read the organization's tags, the list of values under each tag, and the tags set on every project.

3. **Correct the labels.** Select `write:project_tags` to add a value to a tag's list or to set or remove a project's tags. The Admin API for project tags is in beta. Both tag scopes act on projects across the organization, and private projects are included.

4. **Read limits and requests.** Select `read:spend_limits`, from the Spend Limits API, to see which spend limit applies to each member and to read increase requests.

5. **Act on them.** Select `write:spend_limits` to approve or deny an increase request, or to set or clear a per-user limit.

A report-only version of the script stops at the three `read:` scopes. A version that makes changes keeps those three, because these write scopes don't cover read endpoints.